A shop owner pasted her payment-gateway password into a bookkeeping assistant on the Claude API twenty turns ago. The developer hesitates to delete it, since editing history invalidates Claude's stored reasoning.

Safety and privacy outrank preserved thinking. The password, like any secret or personal data that must be deleted, comes out of every message and every summary holding it, and out of `system` and `tools`. If a compaction block contains it, the developer deletes that block and starts from a summary of their own.

Next, every `thinking` and `redacted_thinking` block after the text's first appearance is deleted, or all of them if the text was in `system` or `tools`. The removal is correct behavior, not a defect to reverse. An application that redacts already-sent turns as a routine should move the redaction ahead of the first send instead.